Two kinds of kill in a Claude Code self-hosted environment (public beta, Team and Enterprise plans) have direct fixes. A runner that needs more memory shows it through a session failing with `Out of memory. The kernel killed`, so allocate more. A pod that is killed while its runner is still draining needs a longer grace period: read the value the runner logs when it starts, and increase `terminationGracePeriodSeconds` to that number or higher.